# Post-incident review: a restart emptied a trial server

**System.** A team was evaluating self-hosted Claude Managed Agents, the arrangement in which the customer runs the server, its database, and the sandboxes where agent tools execute. This review describes an illustrative incident.

**What happened.** An engineer restarted the server on a Friday. On Monday, the agents, sessions, and session history created during the trial were gone.

**Cause.** Nobody had set up a database. That is the default state, and in it the server holds this data in memory, where a restart erases it. With a database in place, the server stores the same data there.

**What the investigation could use.** The team searched for log files written by the server and found none, because the server keeps none. It writes its log to standard error. The trial ran under Docker, which collected that stream, just as Kubernetes or a service manager would have. How long those lines last is up to the team's log pipeline. No traces or metrics existed, since the server records neither until the standard OpenTelemetry environment variables turn them on.

**Follow-up actions.**

1. Set up a database before creating more agents.
2. Enable traces and metrics. They travel only to where the variables point, and a Prometheus endpoint can expose metrics too. The server stores none of this telemetry, so retention has to be set in the collector and the tracing backend.
3. Plan for data outside the database. With the Files API turned on, file contents go to a file store, which is a bucket or a directory, and the database holds each file's name, size, and owner.
4. Decide early on a secret manager. Once one is configured, it receives the secret of each new vault credential, but secrets stored earlier remain in the database.